The Anthropic organization ID, as used when setting up customer-managed encryption keys (CMEK) with Azure Key Vault, is the UUID without the `org_` prefix. Write it in lowercase wherever the Azure commands show `<ORGANIZATION_UUID>`. You can copy it from the [Organization](https://platform.claude.com/settings/organization) settings page in the Claude Console, or in claude.ai from the **Organization and access** page under **Organization settings**. Whoever creates the key in Azure needs this value.